Some of Claude's Microsoft 365 tools won't work for a sales team, and their administrator, Aisha, has been comparing Entra's permission list against her notes line by line to find what is unapproved.

**Test permissions**, in the in-app configuration window of Claude Desktop 20.3155.0 or later, does that comparison for the local Microsoft 365 connector in Claude Desktop on 3P. Aisha selects it and signs in to Microsoft. The result lists each permission that isn't approved yet, together with the tools that can't work without it.

Her laptop receives the connector's entry from device management, so the version matters. The test works on a device that gets the entry from the Enterprise Admin Console or device management in Claude Desktop 20.10192.0 or later. It differs from **Test this connection**, which verifies that the server starts and lists its tools.